**My understanding is that Claude Code 2.1.326 masks the pasted code on all the sign-in screens it restyled, MCP included. Is that right?**

That overstates it. Claude Code 2.1.326 made three sets of screens match `/login`: `/design-login`, `/install-github-app` and the MCP sign-in screens. The changelog gives masking of the pasted code for only the first two, `/design-login` and `/install-github-app`. For MCP sign-in it lists just the matching look.

The Claude apps gateway sign-in screens received a separate improvement in the same release. The sign-in address shown there became a link, and pressing the `c` key copies it.